Deciding how much attention each code change needs was the purpose of a shift in review at Doctolib, as described in Anthropic's Claude Code case study. Instead of relying on one review agent, the healthcare company was assigning privacy, security and other critical dimensions to several agents. The system that Doctolib was building for this was a multi-agent risk assessment framework.